**Approval requirement: how the Claude Tag API represents it**

An approval requirement is one of the settings that make a Claude Tag domain entry read-only, since the Claude Tag API can't set it. In API responses the entry looks like a block entry, and it refuses requests the way a block entry would. Nothing in the response names the requirement, so it's indistinguishable from any other read-only block entry. The Claude Tag API is in beta and limited to Claude Enterprise organizations.